`BetaStopReason.TOOL_USE` is the stop reason that drives a hand-written tool loop over beta messages in the Anthropic Java SDK. Claude can request further tools once it has tool results, so the code repeats for as long as the response stops for tool use. Each pass sends the request again. In this outline, `response` is the first `BetaMessage` and `createParamsBuilder` is the beta `MessageCreateParams.Builder` holding the conversation.

```java
while (response.stopReason().map(BetaStopReason.TOOL_USE::equals).orElse(false)) {
    // Run the tools, then add the response and the results to createParamsBuilder.
    response = client.beta().messages().create(createParamsBuilder.build());
}
```